**Someone told me Space Grotesk is the font the frontend-design skill recommends as the safe alternative to Inter. Did they get that right?**

They had it backwards. The frontend-design skill, shown in Anthropic's November 19, 2025 article on creating Skills, names Space Grotesk as an example of a common choice that Claude should never converge on across generations. Claude is told to vary light and dark themes, fonts and aesthetics so that no two designs are the same. The skill also bans generic AI-generated aesthetics: overused font families (Inter, Roboto, Arial, system fonts), clichéd color schemes (particularly purple gradients on white backgrounds), predictable layouts and component patterns, and cookie-cutter design with no context-specific character.